Self-hosting a Managed Agents (beta) environment involves a worker, and each SDK keeps the worker class in its own module. Go developers find it in `anthropic-sdk-go/v2/lib/environments`. The Python location is `anthropic.lib.environments`. TypeScript places it among the beta helpers, at `@anthropic-ai/sdk/helpers/beta/environments`. Whichever language is in use, the class to look for is `EnvironmentWorker`.

```typescript
import { EnvironmentWorker } from "@anthropic-ai/sdk/helpers/beta/environments";
```